**monday.com AI Connector: example agent jobs**

The monday.com AI Connector supports several concrete jobs for agents, which its Claude marketplace listing spells out. An agent can convert meeting content into meeting tasks, create a campaign brief, and produce a sprint summary. It can also perform request triage and monitor SLA performance, where SLA stands for service-level agreement.